**We run on AWS too. I assume Inscribe needed a long integration project before it could even try Claude in its stack?**

It didn't, by the account of its CTO. Inscribe integrated Claude with its existing Amazon Web Services (AWS) infrastructure, and CTO and co-founder Conor Burke said in Anthropic's case study: "We started testing and deploying Claude in Amazon Bedrock within a day." He added that this allowed the company "to iterate and refine our AI Risk Agents quickly." Those agents are Inscribe's Claude-powered tools that automate fraud detection, document verification, and risk analysis for banks and fintechs. The case study's summary of results likewise lists implementing the new AI models in one day.